**I need certain things to happen every single time in Claude Code, not only when the model remembers. What do I use?**

Use hooks. A hook deterministically runs logic at a given point in the agent lifecycle, and each point has an event name. Three common patterns are:

- `SessionStart`: dynamically load context each time you start Claude.
- `PreToolUse`: log every bash command the model runs.
- `PostToolUse`: auto-format code after a Write or Edit, which prevents CI failures.

You don't have to write the first one by hand. Ask Claude Code to add a hook for you and describe the event and the action you want, for example formatting after each edit.